**Raise or write a partial row?**

An eval case can complete successfully and still come back without a required field such as `usage`. The script running the Claude application then has a choice: record the row anyway or stop with an exception. It should stop, because a default filled in at that point can produce a value that looks like a measurement and is not one. Raising the error and declining to write the row is what it means for the runner to fail loud.